**Can I get at events while still using `messages.stream()`?**

*Experienced with the Claude API, mostly through `text_stream` in Python. Responses are about to include more than prose. Must I drop the helper to handle the other content?*

Keep the helper. A streamed response may contain text, thinking blocks or tool use, and your code should handle each type appropriately. The stream object from the Anthropic Python SDK's `messages.stream()` is itself iterable, so write `for event in stream:` and branch on `event.type`:

```python
with client.messages.stream(
    model="claude-opus-5-6",
    max_tokens=64000,
    messages=[{"role": "user", "content": "Analyze this problem"}]
) as stream:
    for event in stream:
        if event.type == "content_block_start":
            print(event.content_block.type)
        elif event.type == "content_block_delta":
            print(event.delta.type)
```

A `content_block_start` event opens a block, and `content_block_delta` events carry its incremental content.